**Q: Video in my embedded Zoom meeting stays at low resolution and never goes HD. How do I find out why, and what do I change?**

In the Zoom Meeting SDK for Web, the cause given by the Zoom plugin's troubleshooting guide (in Anthropic's knowledge-work-plugins repository) is that `SharedArrayBuffer` is not available in the page. You can diagnose this by logging whether the page is cross-origin isolated and whether `SharedArrayBuffer` exists:

```javascript
console.log('Cross-origin isolated:', window.crossOriginIsolated);
console.log('SharedArrayBuffer:', typeof SharedArrayBuffer === 'function');
```

The fix is to serve two response headers, known together as COOP/COEP:

```
Cross-Origin-Opener-Policy: same-origin
Cross-Origin-Embedder-Policy: require-corp
```